Procurement specialist Howard is filing the paperwork for his company's Claude Enterprise purchase. His vendor folder template has a slot for the document about how data is processed, and it is empty. He has drafted an email asking someone to attach that document to the agreement.

The document is Anthropic's Data Processing Addendum (DPA), and it is automatically incorporated into the Commercial Terms of Service. Howard therefore does not have to ask for it to be added, because the Commercial Terms of Service already include it. The DPA is available to view, so he can read it and note in his folder that it forms part of those terms. A Business Associate Agreement (BAA) works differently: an organization requests and executes that one with Anthropic.